**A typo fix with a large cost**

Ten turns into a Claude Fable 5.1 agent session, someone corrects "serch" to "search" in one tool's descriptive text and touches nothing else. All the reasoning produced during those ten turns becomes invalid when it is replayed. The cause is the prefix check in preserved thinking, the Claude API test that the content ahead of a `thinking` block has not changed. It matches tools on name, description and `input_schema` together, so the corrected word is a changed definition, reported as `prefix_binding_mismatch` with `pattern=tool_schema_changed`.